**Q: Keel has a strategy library and share links, so I assume whatever I build with it in Claude ends up visible to other people. Correct?**

No. Keel's listing in the Claude marketplace says: "Everything you create stays in your Keel workspace. Nothing is public unless you share it." By Keel's account, a strategy that Claude builds for you from Keel's components, or a backtest that it runs on Hyperliquid history, remains in your own workspace. Making something public is your choice. The plugin, which builds and backtests strategies for Hyperliquid crypto perpetual futures (perps), does let you share a result by link when you want someone else to see it.